**Q: I'm filtering the Compliance API feed on `claude_plugin_enabled` and `claude_plugin_disabled` to catch admins changing plugin install settings. Isn't that the right pair?**

It is the wrong pair for that job. Those two activities record a user enabling or disabling a plugin for their own account. When an org admin changes the installation preference for a plugin, GET `/v1/compliance/activities` records a distinct type, `plugin_installation_preference_updated`:

```
GET /v1/compliance/activities?activity_types[]=plugin_installation_preference_updated
```

The field guarantees differ too. On the admin activity, `marketplace_id` and `plugin_name` are non-optional strings, so you can count on knowing the marketplace and the plugin's name. On the two user activities, those same fields are optional and nullable.